# Incident review: a stale cache and a replayed refresh token

This example review concerns an app on Claude Platform OAuth, a Beta Service that might not be suitable for production use. The affected customer had a `billing:attribution` connection, through which the app bills that customer's Claude organization.

**What happened.** Two workers shared one customer's credentials. At 09:00:00, worker A refreshed correctly: it sent `grant_type` set to `refresh_token`, the `refresh_token`, and the client authentication parameters to the token endpoint, with no `scope` parameter, as a billing connection requires. It saved the new `refresh_token` from the response. At 09:04:00, worker B sent the earlier refresh token from its own cache. Worker A's four-minute-old access token then stopped working.

**Cause.** A refresh token works once. When a token that a refresh has replaced shows up again more than 30 seconds later, all of the connection's tokens are revoked, including the current access token.

**Causes ruled out.** The team checked the other events that revoke a billing connection's tokens:

- Neither the customer nor the app had unlinked.
- The workspace the tokens run in had not been archived.
- Nobody had revoked one of the connection's tokens at the revocation endpoint.
- The app had not exchanged a code from a new authorization request with different scopes for the same user profile, which would have replaced the connection.

Expiry was also ruled out. An access token lasts up to 1 hour, and a refresh token up to 1 year from the code exchange, a limit that refreshing leaves unchanged. The stored `expires_in` and `refresh_token_expires_in` values, which take precedence over those general figures, both showed time remaining.

**Fix.** One process now refreshes each connection, and workers no longer cache refresh tokens.